**Per-platform ratings in review-reputation**

The review-reputation skill in Anthropic's Small Business plugin tells Claude to report every review platform's rating on its own, together with its review count, and never to blend averages across platforms such as Google and Yelp. Its example of a good report reads:

> Google: 4.3 (34 reviews), down from 4.6 last quarter.
> Yelp: 4.0 (11 visible). Different reviewer pools — not averaged.

The skill's reason is that the platforms describe different populations of reviewers, so a blend is a number that exists nowhere, and the owner may repeat it to customers.